Does a second consecutive replay ever happen when you manage a message thread yourself? In this Messages API beta, which stores a Claude conversation for a short time, a replay means resending the entire conversation in a new thread after a continue request fails. The answer depends on the error code. With `thread_not_found`, no: it leads to a replay solely when the last reply wasn't a replay, and otherwise threading is dropped. Two codes get a replay regardless of how the last reply was produced, namely `thread_already_continued` and `thread_continue_in_flight`.